**To save tokens I want to keep every other thinking block. Will the Claude API accept that?**

That pattern fails the prefix check on models with preserved thinking, such as Claude Mythos 5.2. Thinking blocks aren't compared as content, but the ones you send must form an unbroken run. Each block after the first you send must have the same previous thinking block as when Claude produced it. With five blocks, sending 1, 3, and 5 breaks the rule, because 3 originally followed 2. Sending 3 through 5 (oldest omitted), 1 through 3 (newest omitted), or none at all is allowed. Cut from either end rather than from the middle.